Beatriz has finished the handlers that let restaurant owners send menu PDFs from Claude to her ordering product. What remains is putting them behind a web address in her Node app, with checks in a sensible order.

Anthropic's TypeScript sample for file uploads, which use the experimental MCP extension `io.modelcontextprotocol/files`, serves the low-level `Server` from `@modelcontextprotocol/server` 2.4.0 with Express. Host and origin validation come first, then `signIn` on `/mcp`, and then the MCP handler with `responseMode: "json"`:

```ts
import { createMcpHandler } from "@modelcontextprotocol/server";
import { hostHeaderValidation, originValidation } from "@modelcontextprotocol/express";
import { toNodeHandler } from "@modelcontextprotocol/node";
import express from "express";

const HOSTS = ["mcp.example.com"];

const app = express();
app.use(hostHeaderValidation(HOSTS), originValidation(HOSTS));
app.use("/mcp", signIn);
const handler = toNodeHandler(createMcpHandler(makeServer, { responseMode: "json" }));
app.all("/mcp", (req, res) => handler(req, res, req.body));
app.listen(3000);
```

`makeServer` is the function that builds and returns the `Server`. `signIn` is token-checking middleware that Beatriz writes herself.